**Q: How do I see which skills we've already uploaded to our workspace on the Claude API? I only want ours.**

Use `client.skills.list(source="custom")` in the Anthropic Python SDK. The `source="custom"` argument asks for custom skills, meaning the ones that your organization created. The skills are in the `.data` attribute of the response, so loop over that. As shown in the Claude Cookbook custom Skills tutorial of October 15, 2025, each item has `id`, `display_name`, `latest_version_id`, `created_at` and `updated_at`.

```python
skills_response = client.skills.list(source="custom")

for skill in skills_response.data:
    print(skill.id, skill.display_name, skill.latest_version_id,
          skill.created_at, skill.updated_at)
```

In SDK 2.x the Skills API is generally available, so this call needs no beta header.